`service_account_id`, as a grouping field in the legacy Usage and Cost API's usage report, identifies an Anthropic-managed service account whose ID looks like `svac_...`. Claude Managed Agents (beta) sessions are reported under it when they were started with a workspace key or by a deployment. For that usage, two other fields carry no value: `api_key_id` and `account_id` are both `null`.